Fixing the size of Claude's reasoning in advance stops being possible at Claude 4.7. From that generation onward, a Claude API request that includes a thinking budget fails with status 400. The field responsible is `budget_tokens`, written `budgetTokens` in the Java and PHP SDKs and `BudgetTokens` in C# and Go. Delete it and request adaptive thinking, the mode where the model sizes its own reasoning. This Python SDK call to Claude Opus 5.6 shows the accepted form:

```python
client = anthropic.Anthropic()

client.messages.create(
    model="claude-opus-5-6",
    max_tokens=16000,
    thinking={"type": "adaptive"},
    messages=[{"role": "user", "content": "..."}],
)
```